# Support reply: "Our cache writes jump whenever the user types something"

Thanks for the usage logs. Your Claude API agent runs with thinking enabled on a Sonnet model older than 4.6, and `cache_creation_input_tokens`, the count of tokens written to the prompt cache, climbs on turns where a plain user message follows tool use.

That pattern matches thinking-block stripping. On Sonnet models before 4.6, Opus models before 4.5 and Haiku models through Haiku 4.5, a regular user message (one that is not a tool result) sent with thinking enabled removes the previously cached thinking blocks from context. Every message after the first removed block falls out of the cache, which produces the writes you see.

Newer models behave differently. Sonnet 4.6 and later, Opus 4.5 and later (Claude Opus 5.6 included) and Claude Haiku 5.5 keep previous-turn thinking blocks by default, so the identical request leaves the messages cache valid. The same default holds for Claude Fable 5, 5.1 and 5.2, Claude Mythos 5, 5.1 and 5.2, and Mythos Preview.

You also asked whether turning thinking off for those turns would avoid the spike. It would not. Switching thinking on or off between requests invalidates the messages cache on every model, and this is a separate rule from block preservation, so it also applies to the models that keep their blocks. Adjusting `output_config.effort` from one request to the next has the same effect as changing thinking parameters.

Our suggestion is to move this route to a model that preserves thinking blocks, and to hold its thinking and effort settings fixed from request to request.